`workspace_id` in an Anthropic Terraform provider block with `platform = "google_cloud"` holds the ID of the workspace to use on Claude Models on Google Cloud (Anthropic managed). It can identify the Default Workspace or another workspace that you create. An additional workspace can be made in the Claude Console, or with the `anthropic_workspace` resource applied in a separate Terraform configuration.